Three programs at Yuki's agency draw on the same pool of Claude credits. A fourth, a pilot group of enthusiastic software developers, has just been added, and Yuki worries that they could use up funds the others are counting on. She has been planning to check the balance by hand every morning.

Claude for Government offers a spend cap for this. Each program is an organization, a workspace linked to one billing account, which is the credit and seat pool that funds it. To limit how much an organization can spend from that account, a tenant administrator sets a spend cap on it on the Billing page. The cap is optional, but with no cap the billing account's balance is the only limit. Yuki sets one on the pilot group's organization.